# Briefing: Zoom's admin chat scopes for events, legal hold, migration and reports

Zoom's classic OAuth scopes include several chat permissions ending in `:admin` that serve specialized tasks. This briefing covers them as the Zoom plugin for Claude records them in `classic-scopes.md`, part of anthropics/knowledge-work-plugins, which cites Zoom's developer documentation on OAuth scopes.

**Chat events.** `chat_event:write:admin` carries the description "Manage account's chat event info". A single API is attached: Star or unstar a channel or contact user.

**Legal hold.** Chat history legal holds are organized by matter. With `chat_history_legal_hold:read:admin`, an app can list the matters, list the files for a given matter and download them. With `chat_history_legal_hold:write:admin`, it keeps those three abilities and gains Add a legal hold matter, Update legal hold matter and Delete legal hold matters.

**Migration.** History coming from another vendor is moved with `chat_migration:write:admin`. The APIs are Migrate a chat channel, Migrate channel members, Migrate chat messages, Migrate chat message reactions and Migrate 1:1 conversation or channel operations. The companion scope `chat_migration:read:admin` gives information about a migration by way of Get migrated Zoom user IDs and Get migrated Zoom channel IDs.

**Reports.** `imchat:read:admin`, for viewing all users' history and channels, covers two reports, one on chat messages and one on chat sessions. Sending falls under a separate scope without the admin suffix, `imchat:write`, whose one API, Send IM messages, delivers a team chat message to a Zoom Team Chat user or channel.